**Identifying GitHub link and unlink activity in the Compliance API**

An organization on a Claude Enterprise plan that wants to pick out GitHub linking activity can look for two activity types in the Compliance API. When a GitHub account becomes linked through the Claude GitHub App, the type is `github_app_installation_linked`. When that link is ended, the type is `github_app_installation_unlinked`. Both concern the connections that Claude Code uses alongside Claude Tag and Claude Security.